Registering a timestamp, looking up a balance, pulling a receipt or verifying a blockchain anchor can all be handed to an AI in the middle of a conversation, without the user moving to another app. These actions come from the spArxx.io connector in the Claude marketplace, which runs on MCP, the open standard behind Claude's secure, authenticated access to tools.